Fitting Claude Opus 5 answers into a small panel of a user interface is a prompting task. Say in the prompt how long the reply should be, for example "Answer in one short paragraph." A lower level such as `medium` or `low` is no dependable substitute, since on Claude Opus 5 it changes how much thinking happens and does not reliably trim the text that the user sees. The setting with that limited reach is the effort parameter.